**Case study: a tool list rebuilt on every request**

An operations assistant on Claude Mythos 5.1 assembles its `tools` set from whichever connectors are online when a request goes to the Claude API. Claude Mythos 5.1 has preserved thinking, so each `thinking` block's `signature` records the tool set in force when the block was produced. A list that grows later no longer matches, and the reasoning is dropped or the request fails.

**Describing the cause.** In the migration report, the team fills in the identifying columns for this finding (the values are illustrative):

| Pattern | Site (file:line) | Traffic class | Deliberate? |
|---|---|---|---|
| Tool list grows on connect | `agent/connectors.py:88` | Interactive sessions | No |

The site is a file and a line number, and the last column separates an intended edit from an accident.

**Features considered.** The Claude API lets a conversation change tools midway through `tool_addition` and `tool_removal`. Placing a tool's definition inside a message is also possible, in beta under `inline-tools-2026-09-15`. That beta matters here, because a connector that re-lists its tools has no natural append-only form without it. One engineer raised `defer_loading`, which belongs to Claude Platform's tool search feature.

**Recording the change.** The capture had also exposed a size cap that dropped media, and the team kept the two fixes apart, since each cause gets a diff of its own. The tool fix went in first and was numbered 1, and the media fix became 2. After replaying the slice, the team wrote beside each number the break share (the fraction of conversations that lost reasoning) before and after the change.